**Q: I'm new to Claude Code and just found the effort setting. What should I set it to, and should I be changing it for each job?**

Leave it at the model's default for most tasks. That is Anthropic's guidance, as given in Lydia Hallie's July 7, 2026 article on choosing a model and effort level in Claude Code. The default is the level at which Claude scales its token usage to what most people would want to spend on a task.

Treat effort as a manual override for how hard and how long Claude works. Change it deliberately when you have a strong preference for thoroughness or for speed, based on your domain or the type of work you do. Hallie suggests making it a general preference rather than a task-by-task decision.